A bug report lands with the maker of an agent framework: a customer says Claude forgets its reasoning mid-session, and attaches a recording of the requests. The maintainer replays it with her company's own API key and sees the reasoning discarded, apparently confirming the bug.

Nothing is confirmed. On the Claude API, preserved thinking checks each replayed `thinking` block, and a capture that came from another organization still gets its blocks dropped. That drop is not diagnosed, and it teaches nothing about whether the framework edits the history.

Replay the capture with an API key from the organization that produced it. Here that means the replay runs under a key belonging to the customer's organization, or the maintainer reproduces the session under her own organization and replays that new capture with her own key.